An agent can write a file, have its sandbox stop because the session went idle, and still see that file when a later sandbox picks the session up. This holds for self-hosted Claude Managed Agents on both Docker Compose and Kubernetes. The reason is that storage belongs to the session rather than to the sandbox: each session is given a separate volume, `/workspace`.